**Where does the reason for a blocked Claude stream show up?**

Messages API, streaming. I want to log why a response got stopped, but the text events contain nothing about it.

**Answer:** Read the `message_delta` event near the end of the stream. When a safety classifier stops a Messages API response (a streaming refusal), `stop_reason` is `"refusal"`, and `message_delta` also carries a `stop_details` object with two descriptive fields, `category` and `explanation`. After that, `message_stop` ends the stream. For your log, record `stop_reason` together with `stop_details.category` and `stop_details.explanation`. Either of those two fields can be `null`, so let the logger accept empty values and rely on `stop_reason` to decide whether the response was refused.